A regional endpoint on Claude Models on Google Cloud (Google managed) can't be used for Claude Sonnet 5.6, because endpoints of that type don't serve the model. Send requests to a global endpoint or a multi-region endpoint instead. This breaking change concerns code that migrates from one of four models: Claude Sonnet 4.6, Claude Sonnet 4.5, Claude Sonnet 4 or Claude Haiku 4.5.